**Fields of the wait tool entry**

The wait tool lets Claude wait for the result of an async tool call, a slow custom tool call whose output is sent later. Its entry in the Claude API `tools` array has four fields. `type` is always `wait_20261101`, and `name` is always `wait`. `max_wait_seconds` is optional and sets the longest that one wait can last. `cache_control` is optional as well and works as it does on any tool. The smallest entry has only the two fixed fields:

```json
{ "type": "wait_20261101", "name": "wait" }
```